**Q: Security review question: can a developer feed Claude Code fake organization settings by intercepting its traffic?**

Yes. A developer can send Claude Code's traffic through their own proxy and certificate authority. The proxy can then answer in place of Anthropic, so Claude Code in the terminal can accept settings that Anthropic didn't send, instead of the ones you configured in the Enterprise Admin Console. The developer doesn't need administrator access for this. Some other bypasses have a matching key in the computer's managed settings, such as `requiredMinimumVersion` for old Claude Code versions, but this one has none. Only controls outside Claude Code limit it.